The Analytics API and the Spend Limits API are separate tools in Claude Enterprise, and they have different scopes. The Analytics API reads usage: it brings usage and cost data into an organization's own finance tooling, with a key that a Primary Owner generates. The Spend Limits API is the one that sets per-member caps, meaning ceilings on what an individual member can spend.